**HTTP 404 naming the model in the connection test**

An HTTP 404 that names the model, returned by Claude Desktop's connection test to Claude Platform on AWS, is a signal to check the model ID. The ID should be a Claude API model ID, such as `claude-sonnet-5-5`, and not an Amazon Bedrock ID. Claude Platform on AWS uses the same model IDs as the Claude API.